**Is `array_combine` a safe way to join batch inputs and outputs?**

*Experienced PHP dev, new to Claude's Message Batches API. My plan: collect everything from `resultsStream()` into a list, then `array_combine($rowIds, $results)` to write answers back to my database rows.*

Drop that plan, since it depends on position. Message batch results arrive in any order, so the first entry from `resultsStream()` need not belong to the first request you submitted. What links a result to its request is the ID that you gave the request, such as `'req-1'` or `'req-2'`, which the Claude PHP SDK exposes as `$entry->customID`. Keep a lookup table keyed on those IDs:

```php
$rowByRequest = ['req-1' => 101, 'req-2' => 102];

foreach ($client->messages->batches->resultsStream($batch->id) as $entry) {
    $rowId = $rowByRequest[$entry->customID];
}
```

When building the requests, set that ID with the key `customID` or `custom_id`.